**Telling a paused run from a finished one**

Omar's job runner launches `claude -p` and parses the JSON that comes back. It marks some runs as complete although Claude Code had only stopped to wait for a person's answer.

Those runs were deferred. When a `PreToolUse` hook, which runs before a tool call, returns `permissionDecision: "defer"`, the tool doesn't execute and the pending call stays in the transcript. The turn ends with a result shaped like this, shown with the `questions` array emptied:

```json
{
  "type": "result",
  "subtype": "success",
  "stop_reason": "tool_deferred",
  "session_id": "abc123",
  "deferred_tool_use": {
    "id": "toolu_01abc",
    "name": "AskUserQuestion",
    "input": { "questions": [] }
  }
}
```

The `subtype` here reads `"success"`, so Omar checks for `stop_reason: "tool_deferred"`. He then keeps the `session_id` for resuming and reads the tool's `id`, `name`, and `input` from `deferred_tool_use`.